**A channel missing from a Bundle's attachments may still be covered**

Searching a Bundle's attachments for a channel's `slch_` ID and finding no match doesn't clear that channel. The Bundle, a named set of access for Claude in Slack, can reach it through its workspace. An audit with the beta Claude Tag API (Claude Enterprise only) therefore handles the ID prefixes differently: `slch_` points to a single channel, while `slws_` stands for a workspace and every channel in it. The broader attachment is a target of type `slack_workspace`.